**`prefix_diff.py` output is not safe to share**

`prefix_diff.py` compares consecutive captured Claude API requests to find edits that break preserved thinking, the `thinking` signature check on models such as Claude Fable 5.1. Along with a verdict, it prints attribution lines that name the site of a change. Those lines quote the changed conversation content, so the script's output is not safe to share. An attribution line looks like this:

```text
messages[2] (user) content[1] (text) removed: {"text":"<reminder>Answer in one sentenc...
```